Dmitri looks after a busy repository for an online shop. Its list of pull requests includes half-finished drafts, updates opened by bots, and work that was closed last week. He doesn't want review comments landing on any of those, and he doesn't want the same change reviewed twice.

With the Code Review plugin, listed in the Claude marketplace on claude.com, he doesn't have to sort them by hand. The plugin filters out pull requests that don't need review, and it skips four kinds automatically: closed, draft, automated, and already-reviewed pull requests. A teammate's draft is therefore passed over, as is a bot's update or a pull request that has already been reviewed. For the rest, Dmitri runs `/code-review` on the PR branch to launch the full automated review.